Multi-MCP coordination is Pattern 2 in Anthropic's "The Complete Guide to Building Skills for Claude". It applies when a skill's workflow spans multiple services, each reached through its own MCP connection. The guide lists four key techniques for it: clear phase separation, data passing between MCPs, validation before moving to the next phase, and centralized error handling.